**`thinking-binding-controls-2026-08-01` and `fast-mode-2026-02-01` by platform**

`thinking-binding-controls-2026-08-01` doesn't need to match between a refused Claude request and its fallback credit retry (beta), unless the platform is Amazon Bedrock or Claude Models on Google Cloud (Google managed), where the usual same-betas rule applies. `fast-mode-2026-02-01` follows a different pattern. The Claude API exempts it from matching, and Claude Models on Google Cloud (Google managed) requires that the retry leave it out.